**Q: A colleague told me skill-creator's grader records a reason for each pass or fail as well as the overall score. Is that accurate?**

Yes. In the skill-creator plugin from Anthropic's `anthropics/claude-plugins-official` repository, the grader agent's output file, `grading.json`, has an `expectations` array. Each item is a graded expectation with `text` (the statement checked), a boolean `passed`, and `evidence`:

```json
{
  "text": "The spreadsheet has a SUM formula in cell B10",
  "passed": false,
  "evidence": "No spreadsheet was created. The output was a text file."
}
```

The aggregate figures sit in a separate `summary` object, which holds `passed`, `failed`, `total` and `pass_rate`:

```json
"summary": {
  "passed": 2,
  "failed": 1,
  "total": 3,
  "pass_rate": 0.67
}
```

Note that `passed` is a boolean inside an expectation and a count inside `summary`.